# `subagentPromptCacheTtl` and `CLAUDE_CODE_SUBAGENT_PROMPT_CACHE_TTL` in Claude Code

The `subagentPromptCacheTtl` setting and the `CLAUDE_CODE_SUBAGENT_PROMPT_CACHE_TTL` environment variable control the prompt cache time to live (TTL) for Claude Code's "everything else" bucket. Despite the word "subagent" in the names, that bucket covers all requests outside the main conversation, including workflows, in-process teammates, forks, compaction, and session titles. Either control accepts `5m` or `1h`, other values are ignored, and the minimum version is Claude Code v2.1.242.

```bash
export CLAUDE_CODE_SUBAGENT_PROMPT_CACHE_TTL=1h
```